**Review meeting notes: geography questions for a Claude Managed Agents rollout**

*Item 1: where the inference setting lives.* The team's existing Messages API code passes `inference_geo`, the setting for where model inference runs, on each request or relies on the workspace default. Claude Managed Agents handles it differently. The value is pinned in an agent's model configuration and serves the model requests of sessions running that agent. A session that needs another geography overrides the pin when it is created.

*Item 2: agents with no pin.* Several prototype agents set nothing. Each of their model requests follows the workspace's default inference geo, so editing that default affects them. Action: pin the agents whose geography should not track the workspace default.

*Item 3: data at rest.* Workspace geo, the setting for stored data and endpoint processing, is independent of the pin. Managed Agents respects the workspace geo configured in the Claude Console. One attendee asked about Claude Platform on AWS. Data residency is stable on that platform, but workspace geo is not configurable there, and Managed Agents sessions run with a workspace geo of `"us"`.

*Item 4: self-hosted sandboxes.* A proposal described self-hosting as moving the whole session onto the team's machines. The group corrected the wording. With a self-hosted sandbox, tool execution and the sandbox filesystem remain on infrastructure that the team controls. The contents of attached memory stores are still stored by Anthropic, and they are copied to the sandbox for the session. Action: revise the proposal to list those two locations separately.